**Downgrading a group of Premium users on a Claude Team plan**

When many people on a Claude Team plan should drop from Premium to Standard seats, changing them one by one in the Tier dropdown is the wrong route. A single submission should set both totals. Premium can be set lower than the count of members now holding it, and the move to Standard then happens automatically at renewal, but Standard cannot fall below the number of current billable members. Both totals are entered by opening Organization and access, clicking "Manage" under Total seats, and choosing "Add or change seats."